Marek leads a three-person team that uses Claude Code through the Anthropic API. A new colleague asks him a simple question over lunch: once a prompt reaches the server, is it stored encrypted, and can it be not stored at all?

For Claude Code, encryption at rest, which protects data while it is stored, depends on which model provider handles the requests. With the Anthropic API, the protection is disk encryption at the infrastructure level, using AES-256.

The second half of the question is answered by Zero Data Retention (ZDR). With it enabled, there is no server-side persistence. Marek can't assume he has it: ZDR is available to qualified accounts for Claude Code on Claude for Enterprise, isn't part of the standard Enterprise plan, and is enabled per organization by the account team after it confirms eligibility.